**Is `event_deltas[]` a session-stream-only option, or can thread streams in Claude Managed Agents use it as well?**

Thread streams can use it too. Claude Managed Agents (beta) has two stream endpoints, and both accept the `event_deltas[]` query parameter, which turns on live previews of events that are still being generated:

- Session-level stream: `GET /v1/sessions/{session_id}/events/stream`
- Session thread stream: `GET /v1/sessions/{session_id}/threads/{thread_id}/stream`

The thread endpoint matters when subagents are involved, since a subagent's previews appear on that subagent's own thread stream. To show its text as it is written, connect to its thread and add the parameter there. Opting in is per connection, so setting `event_deltas[]` on the session-level stream does not carry over to a separate thread connection.